**`s3:DeleteObjectVersion` across four EFS roles**

`s3:DeleteObjectVersion` permanently deletes an object version. The Amazon S3 Terraform setup file for Enterprise Frontier Safeguards (EFS), published for review only, confines it by prefix in the media-erasure, verify, transcripts and review roles. Two of them also need a source identity, the `aws:SourceIdentity` value of the session.

| Role | Prefixes | Source identity condition |
|---|---|---|
| media-erasure | `media/*`, `safeguards-data/media/*` | none in the policy |
| verify | `verify/*`, `safeguards-data/verify/*` | none in the policy |
| transcripts | `transcripts/*` | `anthropic-efs-transcripts-removal` |
| transcripts | `transcripts/test-setup/*` | `anthropic-efs-transcripts-check` |
| review | `review-cases/*`, `review-summaries/*`, `review-notices/*` | `anthropic-efs-review-removal` |